Pinning a run to exactly the config that was created takes two pieces of information in Claude Managed Agents (beta): which agent, and which of its versions. Both go into the `agent` field of `POST /v1/sessions` in this form:

```
{type: "agent", id, version}
```

A setup step that records only the ID lets later sessions find the agent but leaves the version slot without a saved value. For that reason, the result of `POST /v1/agents` should be stored as a pair, `agent.id` and `agent.version`.